**Q: New to this. Can the Deel plugin help with leave requests in Claude, and can it undo one if plans change?**

Both cases have a tool. The Deel plugin for Claude handles time-off with `create_time_off_request`, which is named for creating a request, and `cancel_time_off_request`, which is named for cancelling one. Handling time-off is one of the tasks that Deel's listing in the Claude marketplace says you can do in natural language, alongside managing contracts, tracking payments, running payroll calculations and querying HRIS (human resources information system) data. The plugin works by connecting Claude to your Deel account.